**Where `BetaSpendSummary` pages come from in Rust**

A page of `BetaSpendSummary` items is what the endpoint `GET /v1/organizations/spend_limits/effective` delivers in anthropic-sdk-rust, Anthropic's Rust SDK. Code written to expect `BetaSpendLimit` items from that endpoint has the wrong type. The beta method that makes the request is `client.beta().organization().spend_limits().effective().list(EffectiveListParams)`, and awaiting it returns `Page<BetaSpendSummary>`.

```rust
// effective_params is an EffectiveListParams
// GET /v1/organizations/spend_limits/effective
let page = client.beta().organization().spend_limits().effective().list(effective_params).await;
```